**`userPluginMarketplacesEnabled` in Code sessions of Claude Desktop on 3P**

`userPluginMarketplacesEnabled`, the key that blocks user-added marketplaces when set to `false`, also changes Code sessions in Claude Desktop on third-party (3P). The `/plugin-authoring` command is off. In Claude Desktop 6.28899.2 or later, plugins located in `.claude/skills` folders don't load in Code sessions, so their hooks and MCP servers don't run. Plain skills in those same folders still load.